Because the AI space is changing so quickly, teams should be encouraged to experiment and learn as they go instead of waiting for all the answers. That advice came from a leader who said new technologies had never before been adopted so fast or integrated so meaningfully into day-to-day work, in her company's experience. She is Samantha Garrett, head of the internal AI Solutions team at Canva, quoted in Anthropic's story about Canva's adoption of Claude.